Before his colleagues add a new tool to Claude, Tomasz, who looks after developer tooling at a logistics firm, likes to know what comes bundled with it and what outside address it talks to. This week the request is for a plugin that helps with the firm's DevExpress applications.

The plugin is Dx Xaf, listed in the Claude marketplace with skills for DevExpress XAF (eXpressApp Framework). Its "What's included" list has a component named Dxdocs, described as connecting to `api.devexpress.com`. Dxdocs appears there alongside the plugin's skills, such as `devexpress-xaf-appearance` and `devexpress-xaf-controllers`.

So Tomasz can write down a direct answer in his notes: Dx Xaf includes Dxdocs, and the host that Dxdocs connects to is `api.devexpress.com`.